An engineer at a game studio, whose bug tracker reaches Claude through a Claude Enterprise MCP tunnel, finds two certificate authorities (CAs) on the tunnel: the lost one and one that setup added. Her instinct is to remove the old entry first and tidy up later.

The switch runs in the opposite order, in three steps:

1. Serve the new certificate, after checking that the stored CA signed it.
2. Check the new CA by comparing its fingerprint, then test the tunnel with a tool call.
3. Revoke the old CA and the setup token.

Revocation comes last. When a CA is revoked, requests fail immediately on any install that still uses it, and a proxy might still be serving the old certificate. These steps cover research preview tunnels in claude.ai only from release 3.0.0.